**Q: SuperMe in Claude: only broad business questions, or can I target someone specific?**

You can target someone specific. Besides asking a business question to find experienced people, the SuperMe connector for Claude lets you search profiles and search work groups. It also lets you ask an individual SuperMe profile directly, so a question can go to one chosen person's profile. A last option is talking to your own profile. All of these are described on the SuperMe listing in the Claude marketplace as things you can do once SuperMe is added to Claude.